The MCP Tool Annotations Interest Group lists implementation work as out of scope. Building SDK features or reference implementations for the Model Context Protocol (MCP) is not the group's primary purpose. One allowance exists: such work may be explored in the experimental repository at github.com/modelcontextprotocol/experimental-ext-tool-annotations, which is the repository for this Interest Group.